**My Claude Managed Agents job hit a bad credential partway through the real task. How do I catch that earlier?**

Send one cheap probe turn before the real kickoff. Session creation catches only part of this class of problem: `sessions.create()` returns a 400 when `limited` networking blocks one of the agent's MCP server hosts. A wrong credential shows up only on first use, and so does a blocked host that the agent reaches only from the sandbox at run time.

Whenever the job depends on MCP servers, credentials or locked-down hosts, start with a message such as:

```
Confirm you can reach <service> and list 1-2 items; don't start the task
```

Verify the reply, then send the real kickoff. A job with no external dependencies can skip the probe.